# Troubleshooting: an MCP server returns 401 with no `resource_metadata`

**Applies to:** MCP clients that implement authorization discovery under the Model Context Protocol specification, version 2026-07-28.

**Symptom:** The client gets HTTP `401 Unauthorized` from an MCP server, finds no `resource_metadata` value in a `WWW-Authenticate` header, and reports that it cannot find an authorization server.

**Background:** The client is looking for protected resource metadata, the document in which an MCP server lists its authorization servers. A server may publish this document at a well-known URI instead of pointing to it in the header. A missing `resource_metadata` value is therefore the signal to probe well-known URIs on the MCP server, and giving up at that point is premature.

**Check whether the sub-path was requested first.** An MCP endpoint at `/mcp` calls for `GET /.well-known/oauth-protected-resource/mcp`. An endpoint at `https://example.com/public/mcp` could host its document at `https://example.com/.well-known/oauth-protected-resource/public/mcp`. For an MCP server that sits at the root, this probe is not applicable, so its absence from the logs is expected.

**Check whether the client continued to the root.** A sub-path document that is not found should lead to `GET /.well-known/oauth-protected-resource`. If the server keeps its metadata there, the response includes the authorization server URL and discovery moves on.

**Check which host was probed.** Both requests go to the MCP server, not to an authorization server.

**If every check passes and nothing is found:** With no URL in the header, no sub-path document and no root document, the example flow offers no more locations to try. The client either aborts or falls back on values that were configured in advance.